**I run a fairly large Wrike workspace, and before letting Claude change anything I'd like to use it just to find and read things. What does the Wrike plugin offer for that?**

For finding and reading work, the Wrike plugin for Claude lists these five tools:

- `search_items` searches for items.
- `get_item_details` retrieves the details of an item.
- `get_items_children` retrieves the children of items.
- `search_spaces` searches Wrike spaces.
- `get_my_inbox` retrieves your own inbox.

All five appear among the 24 tools on the plugin's Claude marketplace listing. They sit alongside other lookup tools aimed at particular areas, for example `get_item_comments` for comments and `get_approvals` for approvals.